**Claude-specific tips in the Zoom plugin's contribution guide**

The Zoom plugin's contribution guide, CONTRIBUTING.md under `partner-built/zoom-plugin` in anthropics/knowledge-work-plugins, offers four tips for contributors who work with Claude. Be specific: its example prefers "Create a use case for RTMS audio streaming to S3" to "write about RTMS". Provide context by sharing relevant existing skills as examples. Iterate by reviewing drafts and asking for improvements. Verify by always cross-checking AI-generated content with official sources.